**Briefing: Portfolio Review in the `/pre-meeting` skill**

The `/pre-meeting` skill in Anthropic's Claude for Financial Advisors plugin sets strict rules for the Portfolio Review part of its client meeting prep doc.

**Figures are quoted, not computed.** Returns, benchmark returns, targets and current weights appear as the connected system returned them. Only two kinds of cell are derived: +/- and Drift, each the difference of the two quoted figures beside it. A figure that did not come back reads "— pending [connector]", and so does any +/- or Drift cell that depends on it. An estimated return is not allowed, nor is a blank that could be read as zero. The fee basis, net or gross, is whichever the system stated; otherwise it reads "— basis not stated by [connector]".

**The custodian fills only part of it.** Whenever a custodian is connected, its scheduled transfers go on the **Cash & flows** line. Where it supplies the shared figures, it also contributes holdings, cash, gains and large flows. It provides no performance vs. benchmark and no drift, so with no portfolio platform connected those read "— pending [portfolio platform]".

**Bad news leads.** When the portfolio trailed its benchmark, the skill has Claude put that first in the tables, and again at the top of Talking Points, with an honest explanation. The stated reason is that "advisors lose trust by dodging it."

**Depth lives elsewhere.** Portfolio Review remains a meeting summary. Instead of expanding it inline, Claude closes it with a single line offering to run `/portfolio-rebalance-review`, which covers a full drift analysis, rebalancing options, tax-aware trades and a rationale memo.